"The account I want isn't even listed," a graduate student in hydrology complains after trying to sign in to Claude Code with her Claude Pro subscription. The login screen gives her no option to authenticate with that account.

When Claude Code doesn't offer the preferred Pro, Max, or Ultra account, the fix is to update Claude Code, in four steps. First, she ends the active session completely from inside Claude Code:

```
/logout
```

Second, she runs the update command:

```
claude update
```

Third, she restarts the terminal completely, which is needed for the change to take effect. Fourth, she starts the tool again and selects the correct account:

```
claude
```

The same sequence applies to individual subscribers on any of the three plans: Pro, Max, or Ultra.